Claude Sonnet 4 is the model that cubic chose for its AI-powered code review platform. Anthropic's customer case study on cubic gives two reasons, which it calls critical capabilities. One is the model's ability to work with development tools. The other is its well-calibrated confidence assessment, meaning that the confidence it reports tends to match how often it is correct.